Before reusing stored Claude reasoning somewhere new, a developer has two things to check, and the platform isn't one of them. Is the account the one that generated the block, or linked to it? Some models' blocks work nowhere else. Does the model have preserved thinking? If so, the block is bound to the system prompt, tools and messages that came before it. A change of platform alone is safe because the thinking block's `signature`, its encrypted full thinking, works across platforms.